Abhinay Kathuria is Director of AI/ML at Zendesk. When choosing a model for Zendesk's custom agents, his team tested models from Anthropic and other providers on the testing system used across Zendesk products. The system scores each model on 15 metrics, using agents like the ones customers actually write. Anthropic's Zendesk case study notes that the team runs it again whenever a new model comes out.